**Good and bad knowledge base titles, according to `/kb-article`**

`/kb-article` is the skill in Anthropic's customer-support plugin (GitHub repository anthropics/knowledge-work-plugins) that turns a resolved issue, common question or documented workaround into a publish-ready knowledge base article built for search and self-service. It teaches title writing through four paired examples.

| Preferred | Weaker | What the preferred title adds |
|---|---|---|
| "How to configure SSO with Okta" | "SSO Setup" | Specificity and the tool name customers search for |
| "Fix: Dashboard shows blank page" | "Dashboard Issue" | The symptom customers experience |
| "API rate limits and quotas" | "API Information" | The specific terms customers search for |
| "Error: 'Connection refused' when importing data" | "Import Problems" | The exact error message |

The reason behind the pairs is stated bluntly in the skill: "Articles are useless if customers can't find them." Every article is therefore to be optimized for search, and the title is one of four tools for doing so. The other three are a plain-language opening sentence, exact error messages and common synonyms.

The title is also the first of five elements that the skill says every article should include. It must be clear and searchable, and it describes the outcome or the problem without internal jargon. After it come an overview of 1-2 sentences on what the article covers and who it's for, a body structured to suit the article type, links to related articles, and metadata made up of category, tags, audience and last updated date.